A nonprofit that wants to handle its DAF donations, its deposits and its gift processing without leaving Claude can find a plugin for that purpose in the Claude marketplace. The plugin is called Chariot, and its listing, which carries an "Add to Claude" link, is at claude.com/marketplace/plugins/chariot.